**Briefing: The Expo Plugin for Teams with Web and Mobile Work**

*Subject.* The Expo plugin for Claude, as listed in the plugin marketplace on claude.com.

*Stated scope.* The listing says the plugin covers eleven areas: Expo Router UI development, SwiftUI and Jetpack Compose components, Tailwind CSS setup, API routes, data fetching, CI/CD workflows, deployment to the App Store and Play Store, SDK upgrades, DOM components, and dev client distribution, counting the two component frameworks separately.

*Web deployment.* A team that builds an Expo website or Expo Router API routes would use the `eas-hosting` skill, which deploys both to EAS Hosting, a paid service. The skill handles exporting the web bundle and managing environment secrets. It also covers this command, which is run for production URLs and for pull request (PR) preview URLs:

```
eas deploy
```

*EAS Observe.* Any task related to EAS Observe, also a paid service, goes to the `eas-observe` skill. Adding `expo-observe` to an Expo project is the first case its description gives, along with the names markInteractive, ObserveInteractiveMarker and the AppMetricsRoot/ObserveRoot HOC, meaning higher-order component.

*Other included items.* Besides its skills, the listing shows PostToolUse and UserPromptExpansion. PostToolUse is described as running after a tool call, while UserPromptExpansion is listed without an explanation.